The `advisor` setting in Claude Managed Agents gives a session a model that its primary thread can consult for guidance mid-turn. It is configured as part of the agent, not as a tool definition, and advisor support is in beta. The setting goes in the agent's `multiagent` block, with the advisor model in place of the `...`:

```
"advisor": {"type": "enabled", "model": ...}
```